A worktree directory outside any git repository once made a Claude Code background session impossible to delete. Version 2.1.216 lifted that refusal and cleared a missing directory at once. Files still in the directory could be lost through agent view, the research-preview `claude agents` screen: its double-press delete removed the directory with its contents and ran the `WorktreeRemove` hook if a hook had created it. The exception was a directory also named in another session's records. The route that left such a directory in place whenever it held files was `claude rm`.